Tomasz builds a hobby weather-station project on weekends and uses Claude Code through his personal Claude Pro account. He has come across two sets of data-deletion rules from Anthropic, one for consumers and one for businesses, and guesses that a coding tool must fall under the business set.

The plan on his account settles it. Anthropic's consumer data-deletion policy covers consumer products such as Claude Free, Pro and Max, and it also applies when accounts on those plans use Claude Code. Tomasz's Pro account puts his Claude Code use under the consumer policy.

Under that policy, a conversation that a user deletes leaves the conversation history immediately and is automatically deleted from the back-end within 30 days. Commercial products, such as Claude for Work and the Anthropic API, are handled separately.